**The `text_delta` delta type**

`text_delta` is the delta type that carries streamed text in the Claude Messages API. It appears as the `delta` of a `content_block_delta` event, and its `text` field holds the next piece of text. The event also has an `index` that identifies the content block the piece belongs to. A piece can end in the middle of a word:

```json
{
  "type": "content_block_delta",
  "index": 0,
  "delta": { "type": "text_delta", "text": "Hello frien" }
}
```